**Which Fable model became the default in Claude Code on November 9, 2026**

A 1M context window, $8/$40 per million tokens (Mtok) and $0.20 per Mtok for cache reads describe the model that Claude Code 2.1.321 made its default Fable model on November 9, 2026. That model is Claude Fable 5.2, identified as `claude-fable-5-2`. Other models price cache reads differently, so the $0.20 figure should be read as this model's rate alone. Running `claude --version` shows which Claude Code version is installed.